**Q: I can't find a test suite in the copilot-kit-ag-ui quickstart. Am I right that it has none? What do I run to check a change, and how do I serve a built version?**

A: You're right: the copilot-kit-ag-ui quickstart in anthropics/claude-quickstarts has no tests, and changes are verified by running the app. There is a type check that covers both workspaces:

```sh
npm run typecheck
```

For a built version, use these two commands:

```sh
npm run build
npm start
```

`npm run build` builds the frontend to `web/dist`. `npm start` runs the server without watch and serves `web/dist` if that directory is present.